**`task_budget` (Claude Agent SDK for Python)**

`task_budget` is a `ClaudeAgentOptions` field of type `TaskBudget | None`, default `None`, that sets an API-side token budget. The value has the form `{"total": <int>}`. It is sent to the API as `output_config.task_budget`, together with the `task-budgets-2026-03-13` beta header.

```python
from claude_agent_sdk import ClaudeAgentOptions

options = ClaudeAgentOptions(task_budget={"total": 100000})
```

The `100000` here is an example token count, not a default.